# Requirement or request: two ways to get a tool call from Claude

In the Claude Messages API, an application that wants a tool called can require the call through the `tool_choice` parameter or request it in the conversation. The model determines which route is open.

| | Requirement | Request |
| --- | --- | --- |
| Setting | `{"type": "any"}` or `{"type": "tool", "name": "send_email"}` | `{"type": "auto"}` plus wording in a `user` message |
| Who selects the tool | Claude with `any`, you with `tool` | Claude, after reading your ask |
| Reply without a call | Not allowed | Possible |
| Thinking or explanation first | None | Allowed |

The requirement column is closed on Claude Opus 5.6 and 5.5, Claude Sonnet 5.6 and 5.5, Claude Fable 5.2 and 5.1, and Claude Mythos 5.2 and 5.1, which answer both types with a 400 error. The `auto` setting works on every model.

A request reads like this: `What's the weather like in London? Use the get_weather tool in your response.` Since Claude might answer without the tool, the application inspects the response for a `tool_use` block, the content block that represents a call:

```python
def called_a_tool(message):
    # message is the assistant message as a JSON dictionary
    return any(block["type"] == "tool_use" for block in message["content"])
```

Some applications force a tool for a reason other than the call itself, and two features serve those cases with `tool_choice` left at `auto`. When the concern is that tool inputs conform to the tool's schema, strict tool use (`strict: true` on the definition) is the match. When the concern is a response in a fixed JSON shape, structured outputs are the match.